**Q: I'm fairly new to the Anthropic Python SDK and was asked to script a check of our organization's compliance settings, and maybe change them later. Do I need to find an ID for the settings first?**

No ID is involved. `client.beta.organization.compliance_settings.retrieve()` takes no arguments at all and sends GET /v1/organizations/compliance_settings. When it's time to change something, use `client.beta.organization.compliance_settings.update(**params)`, which sends a POST to that same path with your parameters as keyword arguments.

```python
settings = client.beta.organization.compliance_settings.retrieve()
```

Both calls return a `BetaComplianceSettings` object, so code that handles the result of a read can also handle the result of an update. These two methods live in the SDK's beta namespace, which is why they start with `client.beta`.